**Handling errors, debugging and naming in UI state code**

Every read or write of UI state in the email agent demo (anthropics/claude-agent-sdk-demos) should sit inside a try-catch block, without exception:

```typescript
try {
  const state = await context.uiState.get<MyState>(stateId);
} catch (error) {
  // deal with the failed read
}
```

To trace what such TypeScript code is doing while debugging, the call to reach for is `context.log()`. When adding a React component to the registry, give it an ID that says what it is and that no other component uses. These three habits are best practices of the demo's UI State and Components System.